**Loading a shared Claude Code plugin for a single session**

A colleague sends a plugin as a `.zip`, and the recipient wants it active in one Claude Code session only. The archive can be loaded as it is, and so can the folder it unzips to or a clone of the plugin's repository. In each case the recipient launches Claude Code from the shell and gives the path to the `--plugin-dir` flag:

```bash
claude --plugin-dir ./deploy-helper
```